The HR director of an architecture firm hears from designers, accountants, and project managers that they want an AI assistant at work. None of them write code, so a developer interface would not help, and the finance team asks that any purchase go through the firm's existing Amazon cloud billing.

Claude Enterprise in AWS Marketplace is the option Anthropic presents for employees. Among the three ways to use Claude on AWS, it is the Claude Apps route, while Claude Platform on AWS and Claude on Amazon Bedrock are API routes. Anthropic describes it as secure products for employees, everywhere teams work, billed through AWS Marketplace, and calls it "A feature-rich way to put Claude in every employee's hands, billed through AWS." Staff can open Claude, ask a question, and work through the answer together with it.